The early stages of the Code Modernization plugin each have their own artifacts, which the `modernize-status` command looks for. The intent stage has `INTENT.md`, recording what the person wants and written by `/code-modernization:modernize`. Preflight has `PREFLIGHT.md`. Assess has `ASSESSMENT.md` and `ARCHITECTURE.mmd`. Map has `topology.json`, `TOPOLOGY.html`, `*.mmd` files and `extract_topology.*`. Extract-rules has `BUSINESS_RULES.md` and `DATA_OBJECTS.md`.